Viktor builds firmware partly on a remote build server and partly in a Linux environment on his Windows laptop. After moving his Claude data to a new machine, he sees **Folders with Code sessions on an SSH host or in WSL that weren’t imported**.

Code sessions on an SSH host or in Windows Subsystem for Linux (WSL) don't move with an export and import in Claude Desktop on third-party (3P). They stay on the old device, where Viktor can still open them. For an SSH session, the conversation is also saved on the host.

The zip file can hold copies of these conversations. If the import brings one, that copy is a session on the new device with no connection to the host or to WSL.